The compensation framework in `/comp-analysis`, a skill of Anthropic's HR plugin, divides total compensation into four components. Base salary is cash compensation. Equity covers RSUs (restricted stock units), stock options or other equity. Bonus includes the annual target bonus and the signing bonus. Benefits take in health, retirement and perks, and the framework notes that this last component is harder to quantify.